Kwame, a finance operations engineer, wants his cost-tracking bot to have the billing role in a workspace. He has seen `"workspace_billing"` among the possible role values of the membership object that the Claude API returns, so he assumes he can assign it to the bot's service account.

He cannot. Service accounts cannot hold the `workspace_billing` role. The value shows up because the `workspace_role` field of the `ServiceAccountWorkspaceMember` response object has the type `WorkspaceRole`, which lists five values, billing included.

The request side is narrower. In the Add Workspace To Service Account endpoint, `POST /v1/organizations/service_accounts/{service_account_id}/workspaces`, the `workspace_role` body parameter has the type `NoBillingWorkspaceRole`. Kwame has to choose among `"workspace_admin"`, `"workspace_developer"`, `"workspace_restricted_developer"` and `"workspace_user"` for the bot.